The Terminal49 plugin for Claude covers four kinds of ocean freight work, according to its listing in the Claude marketplace. It helps users find and monitor ocean shipments and containers. It lets them inspect routes and transport events. Users can also check which shipping lines are supported, and they can create new tracking requests.